Mechanics paste long diagnostic readouts into a car-repair troubleshooting chat. Automatic summarization is switched on, but the developer wants it to happen earlier, at 100,000 tokens, so that the active context stays small.

The feature is threshold compaction, a beta on the Messages API that summarizes older context partway through a request. It starts at 150,000 input tokens by default. The `trigger` field of the `compact_20260112` edit sets a different threshold, using a `type` of `"input_tokens"` and a numeric `value`. With the Python SDK:

```python
response = client.beta.messages.create(
    betas=["compact-2026-01-12"],
    model="claude-opus-5-6",
    max_tokens=16000,
    messages=messages,
    context_management={
        "edits": [
            {
                "type": "compact_20260112",
                "trigger": {"type": "input_tokens", "value": 100000},
            }
        ]
    },
)
```

Once the request's input tokens reach 100,000, the API generates a summary of the conversation and returns it in a `compaction` block.